Research preview tunnels are the MCP (Model Context Protocol) tunnels in claude.ai that an organization upgrades from when it moves to MCP tunnels in Claude Enterprise. Any one of three signs on a tunnel's page identifies one: a **Beta** badge, a **Beta token**, or the absence of a **Connect tokens** section. Organizations that joined the claude.ai research preview already have a **Tunnels** page, yet they must still request access from their Anthropic account team before upgrading.